A computer science student building a Windows video call app for a final-year project asks a basic question: in what order do things happen between switching captions on and seeing words on the screen?

The Windows Video SDK example on live transcription in the partner-built Zoom plugin (part of Anthropic's knowledge-work-plugins repository) lays the flow out in three steps. First the app enables transcription by calling `startLiveTranscription()`. Next it receives captions through a callback, a function that the app implements and the SDK calls, named `onLiveTranscriptionMsgInfoReceived()`. Last, it displays or processes the text.

In the example, the callback sits in a class derived from `IZoomVideoSDKDelegate` and forwards each caption to `m_transcription`, the example's `TranscriptionManager` object, which prints it:

```cpp
void onLiveTranscriptionMsgInfoReceived(ILiveTranscriptionMessageInfo* info) override {
    m_transcription->OnMessageReceived(info);
}
```